One replacement covers four retired Sonnet versions on the Claude API. Requests for "sonnet 3.5", "sonnet 3.7", "sonnet 4" or "sonnet 4.0", and "sonnet 4.5" should all be met by suggesting Claude Sonnet 5.6, `claude-sonnet-5-6`. These retirements also apply on Microsoft Foundry, Claude Platform on AWS and Claude Models on Google Cloud (Anthropic managed). Amazon Bedrock and Claude Models on Google Cloud (Google managed) run on separate timelines, and Claude Sonnet 4.5 remains served through Bedrock's `bedrock-runtime`.